Tomás manages customer acquisition for a travel company that advertises on several platforms. He wants a combined view of what acquisition costs, but he worries that spend is counted twice, or that it covers different dates and currencies than the bookings in the company's own records.

For this he can use `attribution-channel-economics`, a skill in Attribution PPC & Organic - Automations.app, which is a plugin listed in the Claude marketplace. The skill is meant for when blended acquisition economics is the primary task.

It calculates total deduplicated paid spend, meaning spend with duplicates removed, in the same currency and the same window as verified first-party outcomes. In Tomás's case, those outcomes would be the verified bookings his company records itself. Matching currency and window addresses the mismatch that he was worried about. The plugin's 16 skills, this one included, are read-only.